**Q: I counted two dozen tools on the CoinDesk page in the Claude marketplace. Did I get that right, and how do they break down?**

Your count is right: the listing for the CoinDesk Data & Indices Connector names 24 tools. They fall into five areas. Spot markets have six tools, indices have two, futures have nine, options have six, and news has one, which adds up to 24. Every name starts with `fetch_`, followed by the area, as in `fetch_spot_tick`, `fetch_index_tick`, `fetch_futures_tick` and `fetch_options_tick`. The lone news tool is simply `fetch_news`.